A request to Claude Platform on AWS that doesn't specify `inference_geo` still ends up with an inference geography. It falls back to `global` unless its workspace has a default configured, in which case the default applies. That workspace setting is named `default_inference_geo`. The platform provides it along with another workspace-level geography control, `allowed_inference_geos`.